# Code Review: Trimming Thinking Blocks in a Python Client for Claude Opus 5.6

The change under review shortens history before calling Claude Opus 5.6 on the Claude API. Messages stay as they were, but only the first and last thinking blocks are kept, and every request in every conversation gets a new setting:

```python
kept = thinking_blocks[:1] + thinking_blocks[-1:]

thinking = {
    "type": "adaptive",
    "block_binding": {"prefix_mismatch_behavior": "drop_block"},
}
betas = ["thinking-binding-controls-2026-08-01"]
```

**Comment 1: the trim leaves a gap.** Claude Opus 5.6 runs the prefix check, which validates thinking blocks that are sent back. Thinking isn't compared as content, but each block after the first one sent must follow the same thinking block it followed originally. With three or more blocks, `kept` removes the middle ones and fails. Omitting the oldest blocks, the newest blocks, or all of them is allowed. For example, `thinking_blocks[-2:]` is an unbroken run.

**Comment 2: `"drop_block"` is masking the bug.** This value is a recovery step for the later requests of one conversation after it returns a 400 error. Dropping thinking has a cost, so it shouldn't be sent everywhere to hide errors.

**Comment 3: choose a consistent strategy.** Either make the client append-only, so that it causes no failures, or send `"error"` on each request and catch the 400:

```python
thinking = {
    "type": "adaptive",
    "block_binding": {"prefix_mismatch_behavior": "error"},
}
```

The beta header is still required.

**Comment 4: ports to other SDKs.** `prefix_mismatch_behavior` determines the result of a failed check; when it's unset, the result depends on the model called. The equivalent name is `PrefixMismatchBehavior` in the Go and C# SDKs and `prefixMismatchBehavior` in the PHP and Java SDKs.